**Why an Agent SDK session starts with no git status snapshot**

Leaving the system prompt unset in the Agent SDK does not get you Claude Code's git status snapshot, the summary of branches, status, and recent commits read at conversation start. With nothing set, the SDK falls back to its minimal default prompt and the snapshot is omitted. Supplying a custom system prompt or a custom main-thread agent has the same effect, and `includeGitInstructions` being `true` changes none of these cases. Outside bare mode, the way to preserve the snapshot is the `claude_code` preset with no custom `agent`.